**What the synthetic test data notebook contains**

The Claude Cookbook notebook "Generate synthetic test data for your prompt template" (August 16, 2024) provides Python functions for four jobs:

- extracting variables, the `{{double-braced}}` placeholders, from a prompt template
- constructing example blocks, which are XML-formatted sets of variable values
- generating test cases with Claude through the Claude API
- iteratively refining the results

Its helpers include `extract_variables` for the first job and `construct_example_block` for the second.